**Q: Our Zoom chatbot sends its reply, but nothing appears in Team Chat. What are the usual culprits?**

Three common causes appear in the Team Chat troubleshooting guide of the Zoom plugin for Claude, in Anthropic's knowledge-work-plugins repository. The first is a wrong `to_jid`; it should be the `toJid` value from the webhook payload. The second is a missing `account_id`, which chatbot messages require alongside `robot_jid` and `to_jid`. The third is an incorrect content format. The guide illustrates the first two like this:

```javascript
await sendMessage(payload.toJid, accountId, content);

{
  "account_id": process.env.ZOOM_ACCOUNT_ID,
  "robot_jid": process.env.ZOOM_BOT_JID,
  "to_jid": toJid
}
```